**We're adding user profiles to our requests. Anything to change for Safety Cases?**

*On Claude Platform with Enterprise Frontier Safeguards. We never configured case storage because I understood it to be optional.*

One change is required: give the workspace a Case bucket. That's a bucket in your own cloud account where Anthropic writes readable Safety Cases and Transcripts, selected per workspace under **Safety Case and Transcript storage** in the Claude Console.

Your understanding holds in general, since a Case bucket is otherwise optional on Claude Platform. Messages sent with a user profile are the exception in Enterprise Frontier Safeguards (beta). If the workspace lacks a Case bucket, you receive no Safety Cases for those messages. On other platforms, check the Case bucket requirements separately.